A maintainer returning to a Claude API integration after some months away needs to learn what moved in the meantime. A new model may have arrived, a feature or parameter may have been added, or a default may differ from before. Claude Platform lists such changes with their dates, so the maintainer can read forward from the last time the code was touched. That dated list is the Release Notes page, at `https://platform.claude.com/docs/en/release-notes/overview.md`.